Three Zoom Meeting archiving endpoints appear with nothing but an `:admin` scope in the Zoom plugin's granular scopes reference, kept in Anthropic's knowledge-work-plugins repository. Deleting a meeting's archived files is paired with `archiving:delete:archived_files:admin`. Retrieving archived file statistics is paired with `archiving:read:archived_file_statistics:admin`. The third, obtaining a meeting's archive token for local archiving, breaks the naming of the other two by using the `meeting` prefix instead of `archiving`: its granular OAuth scope is `meeting:read:local_archiving_token:admin`.